The link between a service account and a workspace can be deleted from either direction in the Claude API. Starting from the workspace, the call is `DELETE /workspaces/{workspace_id}/service_accounts/{service_account_id}`. Starting from the service account, it is `DELETE /v1/organizations/service_accounts/{service_account_id}/workspaces/{workspace_id}`. Both target one and the same membership. The version that leads with the service account is called Remove Workspace From Service Account, and it accepts only an OAuth access token with the `org:admin` scope, not an Admin API key.